**Adding a new hire without doing it by hand**

Marisol runs onboarding at a logistics startup. Every Monday she messages an administrator a list of new colleagues' email addresses and waits for each person to be added to the company's Anthropic organization. She wants her onboarding script to do that step.

The Create Invite endpoint of the Claude API fits this job, because it invites a user to join the organization by email. Her script sends a `POST` request to `/v1/organizations/invites` with the address and a role:

```bash
curl https://api.anthropic.com/v1/organizations/invites \
    -H 'Content-Type: application/json' \
    -H 'anthropic-version: 2026-10-21' \
    -H "Authorization: Bearer $ANTHROPIC_API_KEY" \
    -d '{
          "email": "user@example.com",
          "role": "user"
        }'
```

The `anthropic-version` header is an optional string on this endpoint. The roles that Marisol may request depend on whether her company has a Console or API organization or a Claude Enterprise organization.